Looking for a custom Agent Skill's scripts under a folder named for its `skill_01...` ID leads to the wrong place. When the Claude Messages API loads Skills into the code execution container, each directory is labeled by name: the `name` from `SKILL.md` for a Skill you uploaded, or a name such as `pptx` for one that Anthropic provides. The location pattern for these copied files is `/skills/{skill-name}/`.